First-break turn is the turn at which a conversation's earlier reasoning first becomes invalid on a Claude API preserved-thinking model such as Claude Fable 5.1. In the baseline of a preserved-thinking migration, it is reported as both a median and a range. Two other figures accompany it: the share of conversations that have a break, and the replayed-thinking coverage of the slice, which is the sample of traffic being measured.